A university lecturer preparing a class on software security wants one real example of a company putting a language model to work on finding bugs that attackers could exploit. Anthropic's customer case study on Semgrep supplies one. Semgrep is a small cybersecurity company located in North America, and it uses Claude in Amazon Bedrock to power many of the AI-assisted features it offers its customers. Amazon Bedrock is the service through which Semgrep reaches the Claude models. The features help developers with three jobs: detecting code vulnerabilities, filtering them, and fixing them. They also aim to minimize false positives, meaning alerts that flag something as a security problem when it is not one, because those alerts waste engineering time. The case study lists the product involved as the Claude Platform.